# Briefing: the Acme Insurance manual in the Claude Cookbooks

**What the file is.** Anthropic's GitHub repository anthropics/claude-cookbooks holds the Claude Cookbooks, a collection of code and guides for developers who build with Claude. It includes the file `cost_optimization/assets/policy_manual.md`. This file is sample data, written as an internal "Auto Claims Adjudication Manual" for Acme Insurance, a made-up company.

**How to treat its contents.** The manual carries a document ID (CLM-ADJ-2024.3), form numbers such as CLM-118, and many dollar limits and thresholds. All of these are illustrative, and none of them is a real insurance rule.

**How it opens.** Section 1, "Coverage Types & Definitions", defines the auto coverage types of the fictional insurer and assigns each one a code:

- Collision is COV-COLL.
- Comprehensive is COV-COMP.
- Liability is COV-LIAB.
- Uninsured and underinsured motorist coverage are COV-UM and COV-UIM.
- Personal injury protection is COV-PIP.
- Rental reimbursement is COV-RENT.
- Full glass is COV-GLASS.

**What comes next.** Section 2 is titled "Claim Intake & Documentation Requirements". It begins with the items that Acme requires in every First Notice of Loss (FNOL), whatever the claim type. Among them are the policy number with verification of the named insured, the date, time and location of the loss, photos of the damage, and confirmation that coverage was in force on the date of loss. After these universal items, the manual lists additional documentation by claim type, and collision and comprehensive claims come first.